**A complete change on Kubernetes for a Claude Enterprise MCP tunnel**

"Complete" has a two-part meaning for a change to a Claude Enterprise MCP tunnel on Kubernetes: no old pod is left, and each new pod is Ready, which means connected to Anthropic. When new pods fail to become Ready, the rollout has stalled. Correct the cause immediately, because the old pods that remain keep serving only until they restart.